Interleaved extended thinking, in which Claude thinks between tool calls, is the only case where `budget_tokens` may be larger than `max_tokens` on Claude Platform. The reason is scope: the budget then covers every thinking block within one assistant turn. A limit still exists, since a budget above the model's context window returns a 400 error. Extended thinking (type `"enabled"`) is deprecated, and it interleaves only with the `interleaved-thinking-2025-05-14` beta on models where that beta takes effect, such as Claude Haiku 4.5.